In the social studies worksheets of Anthropic's `k12-lesson-differentiation` skill, tasks are pulled one at a time from shared content, each followed by a workspace block:

```json
{"type": "from_shared", "key": "tN", "label": "N"}
```

Source-analysis task text is therefore identical on all three tiers and never re-typed. Writing space is automatic, so no answer boxes are added. At most one scaffold block, headed "For Task N — ...", may sit directly above a task, on the Below tier only and following the scaffold fade of rules R4/R7. Tier-only add-ons, such as the Above "Go further" extension, get their own headed sections.